**Q: Why does a Claude Code cloud session get a 403 when it downloads a source archive of a public GitHub repo? Anyone can fetch it!**

Being public isn't the test; being attached to the session is. In Anthropic-hosted environments, GitHub operations pass through a GitHub proxy that serves API requests for the repositories attached to the session. An API request for any other repository returns a 403 whose message begins with `GitHub access to` and includes `is not enabled for this session`.

Source archives follow the same rule. A fetch over either of these URL forms gets that 403 when the repository isn't attached, public or not:

- `github.com/{owner}/{repo}/archive/`
- `codeload.github.com`